Under Anthropic-managed execution, three jobs belong to Anthropic: managing containers, executing the code, and communicating tool calls securely. This is the managed approach to programmatic tool calling on the Claude API, in which Claude calls a developer's tools from code it writes. It amounts to sandboxed execution delivered as a service, and it is safe and secure by default. The Python environment is opinionated, and both that environment and its instructions are optimized for Claude. It requires the code execution tool, version `code_execution_20260120` or later, on a supported model such as Claude Opus 5.6.